Elena's team runs Claude Code cloud sessions. After the organization tightened its policy, sessions start normally but lack some MCP servers from their cloud configuration, and her automation's attempts to add servers partway through have no effect.

The cause is the managed setting `disableSideloadFlags`. In a cloud session, Claude Code doesn't exit over `--mcp-config`. It starts the session and ignores server-delivered `--mcp-config` entries. It also ignores server-delivered MCP updates mid-session, which is the path behind cloud session configuration and behind SDK `setMcpServers()` calls that reach those sessions.

Some entries are exempt both at startup and later. They include in-process entries with `type: "sdk"`, a Claude Tag session's Slack tools, and, on Claude Code v2.1.301 or later, a self-hosted runner's repository tools. Elena can expect those to remain.